**Q: I want to write a hookify rule by hand. What are the steps, and when can I try it out?**

The writing-hookify-rules skill of the hookify plugin (anthropics/claude-plugins-official) lays out six steps:

1. Identify the unwanted behavior.
2. Determine which tool is involved, such as Bash or Edit.
3. Choose the event type, the kind of action that triggers the rule, such as `bash`, `file` or `stop`.
4. Write the regex pattern.
5. Create the file `.claude/hookify.{name}.local.md` in the project root.
6. Test immediately.

You can try the rule as soon as the file exists, because hookify reads rules dynamically on the next tool use.